Disk alerts wake the on-call contractor for a small hotel group at 2 a.m. A forum answer offers a one-line cure, and with hardly any agent sandboxes running, the leftover volumes look abandoned:

```bash
docker volume prune --all   # never run this on the stack's Docker host
```

This host runs self-hosted Claude Managed Agents on Docker Compose, and that command must never be used on it. Each session keeps its files on its own `/workspace` volume. A sandbox stops when its session is idle, by default 1 minute after a turn, while the session remains live and its next sandbox expects the same files. The prune deletes the files of those live sessions between turns, including half-built room-rate sheets.

The contractor can start with `docker system df -v`, which shows each volume's size.